An Owner of a design studio's Claude Team plan adds a stock-photo connector for the organization. The vendor had said that staff could register with their Claude accounts, yet the Owner saw no such choice and suspects a setup mistake.

Nothing is wrong. The vendor uses the beta Claude sign-in option for connectors, and on the Team plan the "How do you want to sign in?" dialog box doesn't appear when an Owner adds the connector for the organization. It appears when a member first connects the connector, and again when that member retries an unfinished first sign-in.

Each designer therefore sees "Continue with Claude" and "Use a different login" at their own first connection, on claude.ai or in Claude Desktop. Members who connect from the Claude mobile apps don't see the dialog box and use the vendor's login page.